Four owed refunds were withheld, three tickets had tool calls that never ran, and every routing request was rejected when Anthropic ran legacy customer support prompts on Opus 5.5. Contradictory refund rules caused the withheld refunds, as Opus 5.5 asked the customer to confirm. The unexecuted calls came from a manual scratchpad clashing with the model's built-in thinking, which put the tool call inside the reasoning. A retired thinking setting made the API refuse the routing requests outright. Anthropic cited these three failures to explain why accuracy rose by around 2 percentage points after running `/claude-api prompt-audit` in Claude Code.